Running infrastructure alone at a small analytics startup, Jonas has spent an afternoon on a deployment question. He has been asking in an unrelated community chat because he doesn't know where such questions belong.

For Claude apps gateway, the service an organization deploys between Claude Code users and its model providers, three channels take questions, feedback and problem reports:

- Claude Code support, at `https://support.claude.com/en/collections/14445694-claude-code`.
- An issue on the Claude Code GitHub repository, at `https://github.com/anthropics/claude-code/issues`.
- The organization's Anthropic account team.

For a gateway problem, Jonas includes the gateway's stderr for the relevant window, `gateway.yaml` with secrets redacted, the gateway version and what changed recently. Before posting to a public issue, he reviews and redacts the stderr, because it includes the audit event stream and the audit log records developer identities.